**Scope of steps 2 to 6 in the `v1beta1` move**

The move of self-hosted Claude Managed Agents sandboxes on GKE to Agent Sandbox `v1beta1` mixes two scopes. Steps 2, 3 and 6 are repeated for every environment: editing its values file, switching its sandbox chart, and updating owner references in its namespace. The switch uses that environment's own namespace, Helm release, values files and `--set` options. Step 4, the loop that re-stores objects, spans the entire cluster, and step 5, the `storedVersions` patches, is run a single time for the cluster.